Rosa runs a small bakery and tracks monthly sales by product in a spreadsheet inside Claude. For her business partner, she has been retyping the totals into a separate drawing tool to make a picture of the trend.

That extra step isn't needed. Claude Sheets, the spreadsheet built into Claude (in beta on Pro, Max, Ultra, Team, and Enterprise plans), offers bar, line, and pie charts, plus a wide range of other chart types that Claude can generate.

To make one herself, Rosa selects the cells with numbers, chooses "Insert chart" in the toolbar (or right-clicks and selects "Make chart"), and picks a chart type. To have Claude build it, she selects her data, chooses "Insert chart," describes what she wants, and selects "Make this chart." When Claude does the work, it counts toward her usage limits.